**Q: Which package do I install to use Claude Managed Agents from Python? Is there a separate agents library?**

Install the Anthropic Python SDK. Its package name is `anthropic`, and it covers Managed Agents:

```bash
pip install anthropic
```

Import it under the same name and build a client:

```python
import anthropic

client = anthropic.Anthropic()
```

The Managed Agents calls sit under the client's `beta` namespace. You use `client.beta.environments.create` to make an environment, `client.beta.agents.create` to define an agent, and `client.beta.sessions.create` to start a session that runs that agent. One `pip install anthropic` gives you all three.